**Retrying a refused extraction job**

Tomasz extracts product data using `output_format`, and his pipeline also calls MCP connector tools. After a refusal, he wants to move the job to the fallback model and still claim the refund for the cache miss.

In the beta Messages API, the refusal's `stop_details` shows a `fallback_credit_token`, the refund code, beside `fallback_has_prefill_claim: false`. That value tells him to resend the original request body unchanged with the token attached. Appending the partial answer isn't available when there is no continuable partial content, or when the request uses `output_format` or a `tool_choice` that forces tool use.

His setup can hit an exception. If such a request was refused after server tools, including MCP connector tools, had already executed, neither retry form may work. When the exact-body retry gets a 400 saying the token must be redeemed by continuing the partial response, Tomasz discards the token and retries without it.